A sailing school's study app attaches the supporting pages of a PDF seamanship handbook to each answer. Students notice that an unrelated extra page is always tacked on at the end of the excerpt.

The cause is how the Claude API citations feature reports PDF locations. A `page_location` citation counts pages from 1, and its end page number is exclusive. A passage found on page 5 therefore looks like this:

```json
{
  "type": "page_location",
  "cited_text": "Water is essential for life.",
  "document_index": 1,
  "document_title": "PDF Document",
  "start_page_number": 5,
  "end_page_number": 6
}
```

Page 6 is the boundary and lies outside the citation. In Python, `range(start_page_number, end_page_number)` gives the pages to attach, here only page 5. This works for handbooks with extractable text. Claude can't cite images, so a scanned PDF without extractable text can't be cited.